**Q: We ran an affinity mapping session and ended up with one huge pile of notes plus a handful that fit nowhere. What would Anthropic's synthesize-research skill say to do?**

Split the huge pile and leave the strays alone. The synthesize-research skill, part of Anthropic's product-management plugin, gives tips for affinity mapping, its collaborative method of grouping observations into clusters. It says a cluster that gets too large probably contains multiple themes and should be split. It calls outliers interesting and says not to force every observation into a cluster. The skill also holds that the process of grouping is as valuable as the output, because grouping builds shared understanding.